`betafallback.WithBetaFallbackState` supplies state to the Claude Go SDK's client-side refusal fallback middleware, the component in `lib/betafallback` that moves a request refused by Claude Fable 5.2 (`claude-fable-5-2`) to a fallback model. It takes a pointer to a `betafallback.BetaFallbackState`, and that state is scoped to one conversation.

```go
betafallback.WithBetaFallbackState(&betafallback.BetaFallbackState{})
```

The middleware itself is registered separately, through `option.WithMiddleware(betafallback.BetaRefusalFallbackMiddleware(...))`, and is the option for platforms other than the Claude API and Claude Models on Google Cloud (Anthropic managed).